Before approving an AI assistant for the incident channel, Rafael, a director of operations at a payments startup, asks one question: who pulls the trigger when production is on fire?

In Anthropic's On-Call Kit the answer is a human. The kit's `CLAUDE.md` sets out a division of labor described as fixed and non-negotiable: Claude gathers evidence, proposes, verifies and communicates, and "Humans decide what to mitigate and when."

The incident loop follows that split. Claude posts a diagnosis and proposes a fix; a human decides; a human, or gated automation, deploys it; and Claude watches the metrics return to baseline. The ends of an incident also stay with people. Incident records, whether threads, channels, pager incidents or tickets, are always opened by a human, and humans always close incidents.